**Streaming code and `anthropic` 1.x: what goes on the inventory?**

*We stream most Claude responses in Python and have a helper that tests object types. What should I search for when coming from SDK 0.x?*

Two patterns relate to streaming. One is `messages.parse(stream=...)`, found by looking for `.parse(` calls that pass `stream=`. The other is what your helper may be doing: an `isinstance(` check against `Stream` or `AsyncStream` that is aimed at message streams.

```python
isinstance(result, Stream)        # review if result is a message stream
isinstance(result, AsyncStream)   # same
```

Both searches produce noise, so classify the matches before you edit. Something like `urllib.parse` or a pydantic `.parse_obj` merely shares a name with the SDK method and is left alone.